**Q: I've got an idea for a small tool and zero coding background. How much faster did Claude actually make it for people to get from an idea to something working on Base44?**

Anthropic's Base44 case study reported that the time from idea to working app fell from multi-day development cycles to same-day deployment. It attributes the change to Claude's "first draft" capability and sums up the shift as weeks to hours. Base44 is a platform that converts natural language descriptions into functional applications, with Claude Sonnet chosen as its default model. As illustrations, the case study says entrepreneurs test ideas the same afternoon they conceive them, and product managers ship tools without waiting for engineering backlogs.